**A secret that a departed contractor once saw**

A contractor who maintained a ski resort's staff-invite script has left, and she knew the secret that the script sends. The resort manages its Claude Enterprise organization in claude.ai, and the developer who inherited the script hopes the secret will simply age out.

It won't. The secret is an Enterprise Admin API key, the credential a program uses to manage a Claude Enterprise organization, and an Enterprise Admin API key doesn't expire. Changing it is a deliberate act with three steps:

1. Create a new key on the API settings page in claude.ai (**API** under **Organization settings**).
2. Switch the script to the new key and check that its calls succeed.
3. Delete the old key on that same page.

If the old key also reads other organizations, its replacement follows the rules for keys under Centralized Management.